Under the outreach-composer skill in Anthropic's Small Business plugin, a follow-up sequence does not keep running on schedule regardless of replies. Any reply from the prospect stops it, and that includes an out-of-office reply until it expires. The thread is then handed to the owner. The skill's explanation is that nothing says "automated" more clearly than a "just following up" message arriving two days after the recipient already answered.